**Why the identity provider must be trustworthy**

Any identity can be asserted by whoever signs the id_tokens that a gateway accepts. For Claude Code developers signing in through Claude apps gateway, that signer is the organization's OpenID Connect (OIDC) provider, such as Okta or Microsoft Entra ID. Since the gateway trusts those signatures, a provider acting maliciously lies outside what its design defends against, and the operator is the one who has to keep the provider secure.